A junior developer, Kenji, is reading a log line from his team's Claude Tag gateway sample and sees a long address-like string naming the caller. He needs to work out which part says which company sent the request and which part says which assistant.

That string is the subject of the Claude Tag identity token, the `sub` claim, and it identifies one agent. According to the README of anthropics/claude-tag-wif-gateway-sample, it has this form:

```
wimse://identity.anthropic.com/org/<YOUR_ORG_ID>/agent/<AGENT_ID>
```

The organization ID is the `org_` segment that follows `/org/`. The last part, after `/agent/`, is the agent ID, and agent IDs are `cagt_` IDs. Kenji can therefore tell the organization from the middle segment and the individual agent from the end. The gateway maps these subjects to principals, the identities in his own system, using entries in `config.yaml`.